**From a freshly made CA to a finished setup run on Docker Compose**

You have generated `ca.crt` and `ca.key` for a Claude Enterprise MCP tunnel, and an Owner has helped add that certificate authority (CA) to the tunnel. The setup component now has to find the files, which this chain copies before it starts setup:

```bash
sudo install -d -m 0700 -o 65532 -g 65532 data/own-ca &&
  sudo install -m 0400 -o 65532 -g 65532 /path/to/ca.crt /path/to/ca.key data/own-ca/ &&
  docker compose run --rm -T setup
```

The original key then goes to your secrets manager, while the deployed copy remains for setup to read. Before running the chain, edit `docker-compose.yaml` so that `--register-ca` becomes `--ca-dir=/data/own-ca`.